A vendor manager has been burned by suppliers who vanished after the contract was signed and missed their dates. Before recommending an AI provider, he wants to hear how one behaved during an actual implementation.

IG Group's account of working with Anthropic on Claude for Work addresses this. In Anthropic's case study, Olga Pirog, who leads IG Group's Data and AI transformation team, says what differentiated Anthropic was "their commitment to coming on the journey with us." She describes Anthropic's teams as showing exceptional problem-solving abilities, including navigating difficult conversations with stakeholders and complex approval processes. On reliability, she states: "Anthropic is the only generative AI company that delivered on time, all the time." These are Pirog's judgments, based on IG Group's experience as a customer.